# The RAG Pipeline with Claude, from Document to Answer

Retrieval-augmented generation (RAG) lets Claude answer questions using information from your own knowledge base. The system finds the passages that match a question and places them in the prompt. A complete pipeline has seven steps:

1. Chunk the source documents.
2. Generate an embedding, a list of numbers representing the text, for each chunk.
3. Store the embeddings in a vector database.
4. When a user asks a question, embed the query.
5. Find the most similar stored embeddings using cosine similarity.
6. Add the relevant chunks to a prompt together with the user's question.
7. Send the enhanced prompt to Claude for a response.

These steps fall into two phases. Steps 1 through 3 are preprocessing and are finished ahead of time, before anyone has asked anything. The system then pauses. Steps 4 through 7 run only after a user submits a query.

The vector database connects the two phases. It is a specialized database optimized for storing, comparing and searching through long lists of numbers, which is exactly what embeddings are. During preprocessing it receives the normalized chunk embeddings, meaning vectors scaled to a magnitude of 1.0. At query time it is searched for the stored embedding closest to the question.

Claude enters at the very end. The final prompt carries two things: the question the user asked and the most relevant text chunk that retrieval found. Because that context is in the prompt, Claude can give an informed answer based on the specific information in the knowledge base.